**Default OAuth endpoint discovery for tunneled MCP servers**

Default endpoint discovery in Claude Enterprise reads OAuth URLs from two metadata documents: the authorization server's metadata and the MCP server's `/.well-known/oauth-protected-resource`. For an MCP server behind an MCP tunnel, sign-in then fails in two situations. A private authorization server may list internal hostnames, which is usual. A public one may have a source-IP allowlist that blocks Anthropic's outbound IP addresses. In either situation, choose one of two methods: Tunnel OAuth configuration, where a connector setting holds the URLs, or split metadata, where the documents list separate hostnames for browsers and for Claude.